**Why fall back to the tool name for `description`?**

*A teammate's Python helper for declaring MCP tools has `tool.description or tool.name`. Can I simplify it to `tool.description`?*

Keep the fallback unless every tool on the server has a description. Claude Managed Agents (beta) requires a non-empty `description` on each custom tool, and tools wrapped from an MCP server get no exemption. The `or` supplies the tool's name when the server provides nothing:

```python
def to_custom_tool(tool: types.Tool) -> BetaManagedAgentsCustomToolParams:
    return {
        "type": "custom",
        "name": tool.name,
        "description": tool.description or tool.name,
        "input_schema": cast(Any, tool.inputSchema),
    }
```

Without it, a missing or empty server description would produce a declaration that breaks the Managed Agents API's rule.